**Casual and precise requests for the same skill**

One person writes "hey can you clean up this csv". Another spells everything out: "Parse the CSV at data/input.csv, drop rows where column B is null, and write the result to data/output.csv". A skill's tests should include both kinds of message, with different wording, different amounts of detail and different degrees of formality. Varying the prompts in this way is one of the guidelines for designing test cases for Agent Skills evaluations, or evals.